`EnvironmentWorker`'s single-item method is `.handle_item()`, written `.handleItem()` or `.HandleItem()` in other Anthropic SDKs. `EnvironmentWorker` is the worker class for self-hosted Claude Managed Agents sandboxes, where tools run on your infrastructure. The method services one work item that has already been claimed, and it does no polling. Claiming is the job of `.run()` or of the mid-level poller. A `run_one()` method is not part of the class.